"Your Commitment" is the closing exercise of Claude Academy's AI Capabilities and Limitations course. Learners return one last time to the task list they made in Lesson 1. For every task they jot a quick gut-read of where it lands on the continuum of each of the four properties of AI and which mitigations it might need. They then choose one task and one change to make that week, and write the change down.